`starting_at` and `ending_at`, the inclusive start and exclusive end of the date range in the legacy Claude Enterprise endpoint `GET /v1/organizations/analytics/usage_report`, follow a special rule for the final second of a minute. A value in that last second, such as 23:59:59, counts as the start of the next minute. In the request below, the end is therefore read as 2026-03-02T00:00:00Z.

```http
GET /v1/organizations/analytics/usage_report?starting_at=2026-03-01T00:00:00Z&ending_at=2026-03-01T23:59:59Z
```